`IZoomSDKVideoSource` is the interface that a C++ class implements to become a virtual camera in the Zoom Windows Meeting SDK. It is included through `<rawdata/rawdata_video_source_helper_interface.h>`. In the Zoom plugin's example, the class overrides five callbacks: `onInitialize`, `onPropertyChange`, `onStartSend`, `onStopSend` and `onUninitialized`.

```cpp
#include <rawdata/rawdata_video_source_helper_interface.h>

class ZoomSDKVideoSource : public IZoomSDKVideoSource {
    // overrides onInitialize, onPropertyChange, onStartSend,
    // onStopSend and onUninitialized
};
```